The upgrade from Claude Haiku 4.5 to Claude Haiku 5.5 has two separate effects on preserved thinking in the Claude API. Switching models mid-conversation is harmless: Claude Haiku 5.5 reads the `thinking` blocks that Claude Haiku 4.5 wrote, so the earlier reasoning is kept. The new risk is the prefix check, which confirms that the conversation before a replayed thinking block is unchanged. Claude Haiku 5.5 runs it and Claude Haiku 4.5 doesn't, so a harness that worked before the upgrade can fail after it.